**Q: I'm sending a pull request for Anthropic's Rust SDK. The target branch is always `main`, right?**

Only in the public repository. The CLAUDE.md in anthropics/anthropic-sdk-rust says that PRs target the repository's default branch, and in the public repository that branch is `main`. Anywhere else, it tells you not to assume the name. This command shows it:

```
gh repo view --json defaultBranchRef
```

Before you ask for review, rebase onto the current base. A stale base shows up as unrelated changed files in the PR. These branch rules are among those that every generated repository for this API's SDKs shares, whatever the language.